Untrusted output and risky steps are two concerns that appear once real tools replace the stand-ins in an async tool loop on the Claude Messages API. Real output, a test log for instance, can hold text from outside the developer's control, so Anthropic's guidance "Treat tool output as untrusted" applies to it. A tool that takes a risky step, such as a deploy or a payment, calls for the guidance "Handle async tool output safely."